`client.start()` starts a Zoom Rivet server and is awaited:

```ts
await client.start()
```

The call returns the server handler/address. When a Rivet app uses more than one module client, each module should be assigned a unique port. The rivet-sdk skill in the partner-built Zoom plugin places this as step five of the Rivet lifecycle, after listeners are registered and before Marketplace subscriptions are wired.